Suppose a polling job reads an open Safety Case from Anthropic's beta Safety Cases API, within the Compliance API, and the case closes two days later. If the job filters on `created_at`, it doesn't see the closure. The same gap hides a case that later receives a Safety Notice (Anthropic's message about a case), and even a brand-new case can slip past that filter. The job should instead filter on `updated_at`, sent as `updated_at[gte]`.